# Worked example: upgrading a classic project, then restoring the original

Dana works in an Enterprise organization that has just turned on Projects, the public beta feature in which Claude runs a thread for each task from one ongoing conversation. She has three classic projects, the earlier kind in claude.ai chat and Cowork that group conversations and reference files without threads.

**Getting access.** Dana held a **Lite** seat, and on Enterprise that seat type can't use Projects. Her seat was changed to **Standard** at **Organization settings > Members** (claude.ai/admin-settings/members). A **Chat** seat would also have qualified.

**Choosing what to upgrade.** All three classic projects survived the rollout, because members keep them. Dana created each one, and a member upgrades a classic project that they created from the project's own page. "Launch notes" is shared and "Old research" is archived, and projects of those kinds can't be upgraded. She upgrades the third, "Style guide".

**After the upgrade.** Dana now has two projects in place of one:

- The new project holds copies of the instructions, files, and memory from "Style guide". She opens its `UPGRADE-NOTES.md` file to see whether anything was skipped.
- The original "Style guide" is archived.

**Bringing back the original.** A week later Dana wants the classic version again, so she opens its page and clicks **Restore**. The new project doesn't go away. The files that she added to the new project during that week stay there and aren't copied back to the restored original.